A board-game publisher's Java tool uploads draft rulebooks so that Claude can proofread them, each with a 24-hour lifetime. Writing the tool's help text, the developer is about to state that every draft is certain to be erased after a day.

That sentence claims more than the setting provides. In the Claude Files API, `expiresInSeconds` in the Anthropic Java SDK (through `client.files()`, version 2.56.0 or later, no beta header) sets when an uploaded file expires, and a message that references an expired file fails. Expiry, however, isn't a guaranteed-deletion control. Passing `.expiresInSeconds(86400L)` should not be taken as assurance that the data is deleted at that moment. The help text can accurately say that a draft expires a day after upload and that messages referencing it then fail. Before relying on expiry for data handling, he should read Anthropic's published guidance on file expiration.